`async_tools` is the setting that decides whether a Claude Managed Agents (beta) scheduled deployment runs its sessions with async tools. Java and PHP name it `asyncTools`, while C# and Go name it `AsyncTools`. Set it to `{"type": "enabled"}` when you create or update the deployment to turn async tools on, and to `{"type": "disabled"}` to turn them off. The field does not accept `null`: a request that sends it gets a 400 error.

```json
{ "async_tools": { "type": "enabled" } }
```